A relationship with the person who made an introduction can be worth more than the sale it might lead to, and dropping that person's name without permission puts it at risk. So their agreement to be named is confirmed before a referral message goes out. With that agreement in hand, the name belongs in the opening line, since it is the one real advantage such a message has and a second-paragraph mention throws it away. This guidance belongs to the warm or referral pattern of outreach-composer, a skill in Anthropic's Small Business plugin.